**Is bedrock-runtime just a superset of Amazon Bedrock for thinking support?**

*Heard that bedrock-runtime covers everything plain Bedrock does, plus newer models. True for adaptive thinking?*

Almost, with one exception: Claude Mythos 5. For adaptive thinking, in which Claude decides whether and how long to reason on each request, Amazon Bedrock lists:

- Claude Fable 5.1 and 5
- Claude Mythos 5.1 and 5
- Claude Opus 5.5, 5, 4.8 and 4.7
- Claude Sonnet 5.5 and 5
- Claude Haiku 5.5

Amazon Bedrock (bedrock-runtime) lists all of those except Claude Mythos 5. It adds Claude Fable 5.2, Mythos 5.2, Opus 5.6, Opus 4.6, Sonnet 5.6 and Sonnet 4.6, so the extras include older models as well as newer ones. Both lists are for the Messages API.